**Which endpoint and tool the ZDR and HIPAA status covers**

Requests to `/v1/messages` that include the `memory` tool are eligible for zero data retention (ZDR) and for HIPAA readiness. The ZDR eligibility carries a caveat: restrictions apply to Covered Models. Model choice does not limit access to the feature itself, since every Claude model supports it. Because the saved files are stored on the client side, retention of that data is in the developer's hands. These terms describe the memory tool, a stable feature of the Messages API on Claude Platform.